**I heard Claude Code has to connect directly to the Claude API for HIPAA, so our corporate proxy disqualifies us. True?**

That's not correct. Claude Code sessions that pass through a corporate HTTPS proxy remain eligible for the HIPAA configuration, the Claude Enterprise setting for organizations with a Business Associate Agreement (BAA). The condition is that the proxy can reach the required hosts, such as `api.anthropic.com` and the sign-in hosts. If your proxy inspects TLS, you can trust its certificate through custom CA certificates.

You may be thinking of gateways. An LLM gateway, a Claude apps gateway, or any other custom `ANTHROPIC_BASE_URL` makes a session ineligible.